Single questions were all that a debate-coaching app's tests ever covered. Students, however, argue back and forth with the coach for twenty turns, and somewhere in the middle a request may be refused and answered by a backup model. The developer has no idea what his conversation history should contain after that.

He is using server-side fallback on the Claude API, set through the `fallbacks` request field, and a multi-turn conversation raises two separate matters. One is what the response holds after a fallback. That is specified both with streaming and without streaming, so he follows the description that matches how his app receives replies. The other is what to send back on the next turn, which is also specified.

His code therefore needs attention in two places: where it reads the response that followed a fallback, and where it assembles the conversation for the student's next argument.